**Security review question: is there anything on a fresh self-hosted Claude Managed Agents server that I should decide about before agents start working? A colleague said all agent-written code is sandboxed.**

Your colleague is mistaken about dynamic workflows (beta), in which an agent writes a script that starts many agents and merges their results. That script is agent-written code running outside a sandbox, and the feature is on by default. Leave it on only if your organization accepts that.

Three situations call for adjusting dynamic workflows:

* You need a limit on what a single task spends on model requests.
* Background work is in progress and you need to stop it.
* Your organization doesn't allow agent-written code to run outside a sandbox.